An onboarding checklist at a data-pipeline vendor tells new engineers to sign in to every Anthropic site from each organization they belong to, just to confirm that their logins work. The vendor has one organization for its staff and another that serves customers, and it offers those customers Enterprise Frontier Safeguards (EFS). The two organizations aren't linked yet.

That checklist item can do damage in Anthropic's Verification Portal. A company that offers EFS to its customers should hold off on two actions:

- opening the portal from its internal organization
- switching to the internal organization inside the portal

Until the internal organization is linked to the one that serves customers, either action can block the link. The procedure called Get Enterprise Frontier Safeguards for your internal organization gives the order to follow, and the checklist should exempt the portal until that link exists.